**`Google Cloud authentication failed` in Claude Code**

`Google Cloud authentication failed` is the opening phrase of the error Claude Code displays when Google Cloud's Agent Platform answers a request with HTTP 403. Agent Platform uses 403 for authorization denials rather than for expired credentials. In most cases the identity you authenticate with lacks an IAM permission, or the model hasn't been enabled for your project. Claude Code versions before v2.1.273 showed a generic login message for this status instead. The message ends with the status:

```text
Google Cloud authentication failed · ... · if credentials are current, check GCP IAM permissions and Vertex AI model access · API Error: 403 ...
```